**Q: I want a permission rule covering Claude Code's notebook changes in my `notebooks` folder. I assume it has to be named after the NotebookEdit tool?**

Write it as an `Edit` rule. NotebookEdit is the Claude Code tool that modifies Jupyter notebooks one cell at a time, but its permission rules use the `Edit(...)` path format, with a path pattern inside the parentheses. For your folder, the rule is:

```
Edit(notebooks/**)
```

That rule covers NotebookEdit calls on files in the `notebooks` directory. Permission rules go in your Claude Code settings, where they control which tools Claude can use and when it asks you first.